`user.custom_tool_result` is the event a client sends in Claude Managed Agents to provide the result for a custom tool call. It is posted to the session with `POST /v1/sessions/{id}/events`. A session that is blocked on this event sits idle with `stop_reason: requires_action`. The event is distinct from `user.tool_confirmation`, which approves or denies a paused tool call and does not supply a result.